**Marking a file as a PDF for Claude on Amazon Bedrock**

The value `"pdf"` identifies the type of file in a document sent to Claude on Amazon Bedrock. Because the document's name is written without an extension (`"earth"` for `earth.pdf`), the name does not carry the file type. A developer writes `"pdf"` in the required `"format"` field of the `"document"` object, shown here in Python:

```python
with open("./earth.pdf", "rb") as f:
    file_bytes = f.read()

block = {"document": {"format": "pdf", "name": "earth", "source": {"bytes": file_bytes}}}
```